**On-call runbook: refusals reach users although client-side fallback is installed**

*Scope.* This runbook covers a TypeScript service that uses client-side fallback, the beta Claude Platform feature in which SDK middleware retries refused requests on a developer-supplied list of models.

**Step 1. Get a log of attempts.** Register a logging middleware after the fallback middleware. Order matters: middleware in that later position sees every request, retries included, so the log shows whether a second attempt was ever made.

**Step 2. If no retry ever appears, check the method.** The call must be the beta Messages method:

```
client.beta.messages.create
```

Calls made outside the beta namespace pass through untouched.

**Step 3. If the method is right, check the list.** Print the fallback list that the running service passed to the middleware. An empty list turns the middleware off, so a configuration change that leaves it blank stops all retries.

**Step 4. If retries appear but lack a setting, check for streaming.** A fallback entry is the configuration for one model in the list. During a stream, the TypeScript SDK applies nothing from an entry except `model` and `speed`, a limit it shares with the C#, Java and Ruby SDKs. Put the missing value on the request, or disable streaming for that request.

**Step 5. Confirm the fix.** Watch the log from step 1 until a refusal is followed by a request to a listed model.